`portfolio-rebalance-review`, a skill in Anthropic's Claude for Financial Advisors plugin for Claude Cowork, lists seven triggers in its description. They are "portfolio review", "/portfolio-rebalance-review", "drift analysis", "rebalance [client]", "how is [client]'s portfolio positioned", "rebalance rationale" and "map [client] to a model". The bracketed word [client] is a placeholder for the client in question, and the second trigger is the skill's own name written as a slash command.